Requests to the Zoom Contact Center API are built on the base URL `https://api.zoom.us/v2`, and the canonical machine-readable description of the API is the OpenAPI JSON at https://developers.zoom.us/api-hub/contact-center/methods/endpoints.json. Both addresses are given in `contact-center.md`, the Contact Center reference of the partner-built Zoom plugin for Claude. Every method and path in that file's endpoint tables was generated from the official Zoom API Hub `paths` object.